**`speed` and `usage.speed` in Anthropic Go SDK 1.82.0**

The `speed` parameter was added to Messages in version 1.82.0 of the Anthropic Go SDK, released on 2026-10-15, along with `usage.speed`. The release also made a change to spend limits: it returned a Console organization's usage-tier spend cap as a spend limit. That spend limit is read-only.